# Case Study: One Agent, Two Models, One Misleading Gap

This hypothetical case follows a team whose tool-using agent, built on the Claude API, is about to run on two models, called A and B here. They improved it with `/claude-api hillclimb`, which iterates on an app against a fixed eval.

All tuning rounds had been scored on model A. Since the agent would serve both models, the team ran the winning version once on model B before recommending it. Failures vary by model, so a gain measured on A says nothing automatic about B, and the report lists numbers for each model separately.

Model B came out well behind. Before quoting that gap, the team sorted the failed attempts by cause for each model. Many of B's zeros shared one pattern: B used a tool-calling convention that the eval harness rejected, and A never triggered it. A failure mode like this is a bug in the harness that confounds the comparison. It is not evidence that B is less capable. The report therefore gave the gap twice, once including those attempts and once excluding them.

The applied diff also removed a request parameter that errored on the target model. That entry was tagged `[REQUIRED]`, the label for a change that fixes something broken.

Last came the question of what to keep in version control, because neither the eval nor its flow directory had been committed. With updated file and size counts for all rounds in hand, the team weighed committing the eval alone, adding the transcripts too, or skipping the commit. They took the recommended path and committed the eval, so that the next model can be given a new baseline without anyone rebuilding the measurement.